Printing a worked reference table that shows the operation or the answer structure gives away the thinking, so such a table stays with the teacher. Scaffolds that students act on are treated differently: the worksheet carries a blank `fill_table` for them to complete or a `number_line` for them to mark. Either way, each math lesson needs one or more of these visual scaffolds (`data_table`, `number_line`, `fill_table`), registered in `shared` and shown in the plan next to a rationale written for the teacher. The requirement is set by `references/math.md` in Anthropic's `k12-lesson-plan-creation` skill.